A bot written by a solo developer joins the meeting without trouble and asks for a colleague's camera feed, yet not a single picture comes back. He suspects the steps are in the wrong order.

Order and timing are the first two items on the Zoom plugin's "No Frames Received" checklist for the Zoom Windows Meeting SDK. Subscribing, the call that requests a participant's stream, has to come after raw access has started. The guide says to confirm that `StartRawRecording()` or `StartRawLiveStream()` was called before subscribing. These correspond to the SDK's two routes to raw data, raw recording and raw streaming.

The second check is a pause: the code should wait about 500 ms after starting before it subscribes. The developer's sequence therefore becomes start raw recording or streaming, wait roughly half a second, and only then subscribe with `RAW_DATA_TYPE_VIDEO`.